With an empty `tabs` list and a call that passed no `tab_id`, the Claude API has no tab to name, so it adds no tab summary to that browser use tool (`browser_toolset_20260801`) result. A second omission depends on the member alone: any `zoom` result goes without the summary, even if the application attached a `browser_state` block listing open tabs. The summary left out in both situations is the `Tab Context` footer.